The organiser of a school fundraiser has printed material to order and a fixed event date. He needs to know whether the order can reach him in time and what faster delivery would cost compared with slower delivery.

The Print.com connector for Claude, published by Print.com BV, gives shipping estimates inside Claude. It shows the available shipping options, and each one comes with four details: the carrier, the service, the price and the delivery date. With those side by side, he can compare arrival dates against his event and weigh them against cost. One of the connector's tools is `get_shipping_possibilities`, and he reaches the information simply by asking Claude about delivery.